**Q: A `SKILL.md` from an MCP server says "see `references/GUIDE.md`". How is the model supposed to turn that into something it can fetch?**

Relative references resolve against the skill's root directory, exactly as they would on a filesystem. In the illustrative host design of SEP-2640 (MCP Skills Extension, created 2026-04-23), `references/GUIDE.md` becomes `skill://<skill-path>/references/GUIDE.md`. For this to work, the host makes sure the model knows which server the skill came from and what its base URI is, for example by stating both in the result of `read_skill`, the skill-loading tool. The model then calls `read_resource`, the general resource-reading tool, against the right server. If the skill's entry carries a `resources` array, which is the manifest of its files, the host verifies each such read against that array.